Unsure what a commitment covers? Ask your Anthropic account team or contact support first, and accept the terms only afterward. The commitments in question include user profiles that separate traffic before you serve customers (for **Customer use**, where outside people use your product), workspaces that separate traffic within 2 weeks (for **Internal use**, where only your team uses Claude), and multi-factor authentication that resists phishing. Together with the alert deadlines, these are the program requirements that the Verification Portal can have you confirm for Enterprise Frontier Safeguards, a Claude Platform beta.